Sellers who want to see how Anthropic's own salespeople use Claude Cowork from week to week can watch two of them demonstrate some of their regular workflows on demand. One presenter is Growth Account Executive Brittney Tong, and the other is Travis Bryant, who is Head of US Mid-Market GTM. Anthropic offers the session as a webinar under the title "How Anthropic's sales team run their week with Cowork."